**I've been assuming that self-hosted environments in the Anthropic Terraform provider get their own resource type, with networking and package settings like the cloud ones. Have I got that right?**

No, on both counts. The Anthropic Terraform provider has one unified resource, `anthropic_beta_environment`, for cloud and self-hosted environments. The environment type is expressed inside its optional `config` attribute, which has two optional attributes: `cloud` and `self_hosted`.

The networking and package settings belong to the cloud type. `config.cloud` takes `networking`, the network configuration policy, and `packages`, the package manager configuration. For `config.self_hosted`, the schema documents no nested attributes. A cloud configuration has this shape:

```terraform
config = {
  cloud = {
    networking = {
      limited = {
        allow_package_managers = true
      }
    }
    packages = { pip = ["pandas", "numpy"] }
  }
}
```